**`tool_reference` entries in `url_sources` filters**

`tool_reference` is the `type` of each entry in the `tools` list of an `only` or `except` filter within `url_sources`, the Claude API web fetch tool's parameter for choosing which sources supply fetchable URLs (beta Messages endpoint). An entry has the shape `{"type": "tool_reference", "name": "<tool name>"}`. Names come from the request's `tools[]`: `client_tool_results` uses client tool names, and `server_tool_results` uses server tool names.

```json
"server_tool_results": {
  "type": "only",
  "tools": [{"type": "tool_reference", "name": "web_search"}]
}
```